The attorney brief in the internal-investigation skill of Anthropic's employment-legal plugin (claude-for-legal repository) is supplied when a non-lawyer has not reviewed an external response with an attorney. It covers the allegation, forum and deadline, and what the investigation surfaced: findings by allegation, documents reviewed, witnesses interviewed, and whether Upjohn warnings were given. It also covers unresolved evidentiary threads or credibility contests, what the response says and implicitly concedes, open questions, and what could go wrong, such as privilege waiver, inconsistent factual statements or a missed affirmative defense.